Kofi is setting up a saved request in his HTTP client so that teammates can register service tokens for Claude without writing code. He has the URL and the JSON body, but the headers tab is still empty.

The request goes to Create Bundle Credential, a beta Claude Tag endpoint of the Claude API (`POST /v1/organizations/claude_tag/bundles/{bundle_id}/credentials`) that stores a secret on a Bundle. Anthropic's example call sends four headers, written here as curl options:

```bash
-H 'Content-Type: application/json' \
-H 'anthropic-version: 2026-10-21' \
-H 'anthropic-beta: experimental-claude-tag-2026-10-21' \
-H "Authorization: Bearer $ANTHROPIC_API_KEY"
```

The version is `2026-10-21`, and the beta value is `experimental-claude-tag-2026-10-21`. The `Authorization` header carries his Anthropic API key as a bearer token. It is separate from the outside service's secret, which belongs in the `auth` field of the request body.